No pattern check should run on plant records until their timestamps have been shown to line up, and the proof belongs in the investigation's evidence appendix instead of being assumed. Claude receives this instruction from `root-cause-capa`, the skill in Anthropic's Claude for Manufacturing plugin whose time-alignment reference covers timelines in root cause investigations.